**Syntax for an error result in Ruby MCP**

*Q: Ruby `mcp` gem: how do I flag a tool response as an error?*

A: Build an `MCP::Tool::Response` with an array of content items and pass `error: true`. The Ruby weather server tutorial for the Model Context Protocol (MCP) wraps this in a small helper:

```ruby
def error_response(text)
  MCP::Tool::Response.new([{ type: "text", text: text }], error: true)
end
```

Its alerts tool calls the helper with a message such as `"Unable to fetch alerts for #{state_code}."` when the weather request fails. The flag matters most for tools that declare an output schema: they must return conforming structured content, and error results are exempt from that validation, while a bare text result is not an acceptable failure path.